**A note to a new teammate who will build on Claude's PDF support**

You asked what to expect before writing any code against the Claude API.

Expect more than text extraction. Claude can answer questions about the pictures, charts and tables in a PDF as well as its words. Typical jobs are analyzing financial reports, pulling key information from legal documents, helping with translation, and turning a document's contents into a structured format. The feature rests on Claude's vision capabilities, so whatever limits other vision tasks limits PDF reading too.

Model choice will not block you, because every active model processes PDFs. `claude-fable-5-2`, `claude-mythos-5-2`, `claude-sonnet-5-6` and `claude-opus-4-5-20251101` are all on the supported list.

The files themselves can block you. A standard PDF works, but one protected by a password or encryption does not. PDFs travel in a `document` content block, and that block rejects binary formats such as .docx and .xlsx, so turn Word and Excel files into PDF or text first.

Ask early where we deploy. PDF support is stable on all seven listed platforms: the Claude API, Amazon Bedrock, Amazon Bedrock (bedrock-runtime), Claude Platform on AWS, Claude Models on Google Cloud (Anthropic managed), Claude Models on Google Cloud (Google managed), and Microsoft Foundry. Stable status does not mean that every way of supplying the file is open. A PDF can in general be given by URL, as base64 data, or by a Files API `file_id`, yet both Bedrock entries and the Google managed option take base64 only. Microsoft Foundry accepts a `file_id` only on a Hosted on Anthropic deployment.